Treating a missed payment as a likely oversight, and letting the customer off the hook if the money has already been sent, are two reasons given for why a reminder to a customer with a good payment record succeeds. The escape clause in the sample email reads "if it's already on its way, please disregard!" and the message opens without accusation. This reasoning comes from the gentle-reminder example in invoice-chase, a skill in Anthropic's Small Business plugin.